**Q: Getting a 400 from the Claude API on a sub-resource of `/v1/memory_stores`. My header line is `anthropic-beta: managed-agents-2026-04-01,agent-memory-2026-07-22`. Both names are spelled right. What gives?**

The combination is the problem. On the Claude API's memory store endpoints, `agent-memory-2026-07-22` replaces `managed-agents-2026-04-01`, and a request that carries both returns a `400` error. Send only the memory value:

```http
anthropic-beta: agent-memory-2026-07-22
```

This header is required on every request to `/v1/memory_stores` and its sub-resources. Calling through a Claude SDK's `client.beta` namespace avoids the mistake, since the SDK chooses the correct header for each endpoint. One platform differs: on Claude Managed Agents for Amazon Bedrock, memory store endpoints take `managed-agents-2026-04-01` instead.